# Worked example: creating 250 Zoom meetings in one day

A developer wants a script to create 250 meetings through the main Zoom REST API on a Pro account. The rate limiting guide in the Zoom plugin of Anthropic's knowledge-work-plugins repository supplies the numbers for planning the job.

**Which category applies?** Zoom groups endpoints into categories that have different limits. The guide lists Create Meeting as Medium, alongside List Meetings, List All Recordings and Get Past Meeting Participants. Update A Meeting and Add Meeting Registrant are Light, as are Get A Meeting and Get Meeting Recordings. Get Daily Usage Report and List Devices are Heavy.

**Is speed a constraint?** Medium requests are allowed at 20/sec on Pro, compared with 60/sec on Business+ (Business, Education, Enterprise and Partners) and 2/sec with 2,000/day on Free. At 20/sec, 250 calls take about 13 seconds if nothing else on the account is making Medium requests. Later edits would use the Light allowance, which is 30/sec on Pro, 80/sec on Business+, and 4/sec with 6,000/day on Free.

**Is the host a constraint?** Yes. Separately from the account-level limits, Zoom allows 100 meeting or webinar create/update operations per day per user. The cap covers all Meeting/Webinar IDs that a specific user hosts, so a single host runs out after 100 operations. The guide's advice for bulk creation is to distribute the work across multiple host users. For 250 meetings, that means at least three hosts, and any same-day updates count toward each host's 100.

**What about registrants?** Two further per-user limits apply: 3 registrant additions per day per registrant, and 10 registrant status updates per day per registrant. All three per-user limits reset at 00:00 UTC.